The worker-classification skill in Anthropic's employment-legal plugin (claude-for-legal repository) stops when a worker arrangement already exists, and it lets the user past that prospective-only gate solely on an explicit "proceed anyway" or an equivalent instruction. A hesitant "I guess" does not count, and Claude is told to re-prompt. The override is meant only for forward-looking planning, and only when the user has a separate plan for the remediation question.